A marketing designer named Hana is moving to a new Windows PC. Her slide decks carry weeks of comments, her projects use dozens of folders, and her Code sessions work in folders on a mapped network drive. She asks whether a zip file will bring everything along.

In Claude Desktop on third-party (3P), it won't, so her administrator should copy the data instead. An export leaves out live artifacts and the comments on designs and slide decks. After an import, each folder that projects and scheduled tasks use has to be added again by hand. On Windows, an import also leaves out Code sessions and Code scheduled tasks that use folders on a mapped network drive.

The administrator copies her application-data directory and related folders to the same paths. This needs devices configured by MDM or the Enterprise Admin Console, the same platform, and the same user name and home path.